**Which specs does Claude's sign-in follow, and are pushed authorization requests mandatory?**

Pushed authorization requests (RFC 9126) are optional. As for the specs, the flow for signing in with Claude and its ID token follow OpenID Connect Core 1.0, and the discovery document follows OpenID Connect Discovery 1.0.

Plan for two known exceptions:

1. **Signing algorithm:** ID tokens default to ES256, whereas OpenID Connect's default is RS256. Check what your library expects. You can switch your app to RS256 in the Claude Console, and you should accept only the algorithm that your app is set to, except during a switch.
2. **Reauthentication:** Your app can't require a new sign-in.

The feature is a Beta Service, so endpoints, parameters, and behavior can change during the beta.